Future invocations of a skill can be spared from rebuilding the same helper code if the script is written once, placed in `scripts/` and named in the skill's instructions. The evidence for doing so comes from test-run transcripts. Suppose the subagent in each of 3 test cases independently wrote its own `build_chart.py` or `create_docx.py`: the repetition strongly signals that the script should be bundled. Anthropic's skill-creator skill, in the claude-plugins-official repository, asks Claude to watch for this under the principle "Look for repeated work across test cases."